**Q: A customer of ours has 40 employees using our Claude-powered app. Is that 40 user profiles?**

It's one. On Claude Platform, a user profile stands for an end customer, and each end customer gets a single one. When the customer is a company, the company has the user profile and its individual people don't. Create it with `POST /v1/user_profiles`, then send the returned `uprof_` ID on each Claude API request you make for any of those 40 employees. If you also want Anthropic to distinguish requests from different people inside the company, that is handled separately from creating the company's user profile.